Someone working with Twilio Flex, TaskRouter, Studio or Lookup, or with Twilio phone numbers, can bring questions about those topics to Claude or Claude Code. All five are within the stated coverage of the Twilio plugin, according to its page on the Claude marketplace, which names them in addition to SMS, WhatsApp, RCS, Twilio Email, calls, voice AI agents and OTP (one-time passcode) verification.